**I've been restarting the email-agent demo every time I edit an action file. Is there something built in that notices changes?**

There is: `ActionsManager.watchTemplates(onChange)`, defined in TypeScript in the Actions Specification (v2) of the email-agent demo (anthropics/claude-agent-sdk-demos). It watches the actions directory, `agent/custom_scripts/actions`, using `watch` from `fs/promises`:

```typescript
for await (const event of watcher) {
  if (event.filename?.endsWith(".ts")) {
    console.log(`Action template ${event.eventType}: ${event.filename}`);
    const templates = await this.loadAllTemplates();
    onChange(templates);
  }
}
```

Any event on a `.ts` file triggers a reload of all action templates (the files defining one-click actions), not just the file that changed. The fresh list of template configs is then passed to your `onChange` callback.